# Where keys belong when Claude Code runs

Rafael, a DevOps lead at an online retailer, needs the coding agent to authenticate to internal services without exposing the team's keys. Anthropic's enterprise guide to securing coding agents gives different advice for the two kinds of Claude Code session.

For local sessions, on developers' machines, admins block credential files with Read deny rules and set credential masking through `sandbox.credentials` in managed settings. Masking lets a command sign in without ever holding the real value.

For cloud sessions, which run in Anthropic-managed VMs, Owners store keys as Network secrets on shared environments, the environments whose settings members cannot change. The guide is explicit that keys should never go in environment variables there.